**Why marketplace updates keep failing offline**

In an environment where a marketplace's git host is unreachable, Claude Code repeats a failed background refresh each time a session starts, while the checkout already on disk is left where it is. The sequence has two steps. First comes a check for new commits, and when that can't reach the host, an attempt to re-clone follows, which can't succeed offline either. This occurs for any plugin marketplace (a catalog of installable plugins) that has auto-update turned on.